"Full administrative access to organization settings and members" is a sample of the text that a role's `description` field can hold in the Claude API. It accompanies the sample `name` value "Organization Admin", for a role with the ID `rbac_role_01SGBg3kEnZrdsVR2QmyJbvD`. These values make up part of the example 200 response for Get Compliance Role, the endpoint at `GET /v1/compliance/organizations/{org_uuid}/roles/{role_id}` that returns one role of an organization.